**Smallest valid `user.define_outcome` event: what can I drop?** *Writing a config validator for Claude Managed Agents and deciding which fields to mark mandatory.*

Mark `rubric` as required and `max_iterations` as optional. In Claude Managed Agents (beta, header `managed-agents-2026-04-01`), a `user.define_outcome` event states a task and the rubric for grading it, and the rubric can't be omitted. When `max_iterations` is absent, the value used is 3. When it is present, your validator should cap it at 20, the highest setting allowed. This event relies on the default of 3:

```json
{
  "type": "user.define_outcome",
  "description": "Draft a release checklist for the mobile app",
  "rubric": { "type": "text", "content": "Covers build, QA, and rollback steps." }
}
```